An e-scooter charging network publishes a client library, and a separate project holds the sample apps that use it. Running one agent per project left the samples out of step with the library, so the maintainer wants a single agent that sees both.

A Claude Managed Agents session supports multiple repositories. The `resources` list takes one `github_repository` entry per repo, and each entry carries the required `type`, `url` and `authorization_token` fields. In Python:

```python
session = client.beta.sessions.create(
    agent=agent.id,
    environment_id=env_id,
    resources=[
        {"type": "github_repository",
         "url": "https://github.com/owner/client-lib",
         "authorization_token": os.environ["GITHUB_TOKEN"]},
        {"type": "github_repository",
         "url": "https://github.com/owner/samples",
         "authorization_token": os.environ["GITHUB_TOKEN"]},
    ],
)
```

Each token is a GitHub Personal Access Token with access to its repository. List every repo up front, because changing the mounted set later means creating a new session.